A bootcamp instructor wants a true story to show students how one unstated requirement can sink hours of AI-assisted work. David Loker, VP of AI at CodeRabbit, told one in Anthropic's May 27, 2026 article about the company. Building a memory system on a side project, he spent hours iterating with a coding agent until everything ran. When he asked how to use it, the instructions told him to pass in a user token, but there was no login page. He had specified that the system required users and never said they needed a way to sign in. Loker's explanation of the cost was that much more gets built on top before the problem is found: "In AI workflows, late validation can be very expensive."